`response_types_supported`, `response_modes_supported`, and `code_challenge_methods_supported` each contain exactly one value in the discovery document for signing in with Claude (beta). The response type is `code`, the response mode is `query`, and the code challenge method is `S256`. No alternatives are listed for any of the three. A fourth field in the same document, `authorization_response_iss_parameter_supported`, is set to `true`.